A coding-assistant startup knows that its agent changes tools and instructions partway through long tasks. What the team lacks is evidence of which conversations suffer, and a way to tell whether each repair helped.

Running `/claude-api preserved-thinking-migration` in Claude Code answers both questions in its Measure and Fix steps. This `claude-api` skill subcommand deals with preserved thinking on the Claude API, under which changing the `system` prompt, `tools`, or earlier messages invalidates a later `thinking` block.

During Measure, the skill replays sessions it captured from the team's own integration using `"drop_block"`. Its output identifies the conversations that lose `thinking` blocks, the turn where the loss happens, and the reason.

During Fix, each offending edit is swapped for the matching pattern from the "Change tools or instructions without failing the prefix check" documentation. The skill measures again after every individual fix.